`default_installation_preference` is a field of the `plugin_marketplace` object in the Claude Enterprise Plugins API. On an organization marketplace, it is the organization-wide installation value for every plugin in the marketplace that has no setting of its own. If nobody has ever set it, the value is `not_available`. On a member's personal marketplace, the field is `null`.